**`status.healthy` when webhooks go quiet for outside reasons**

`status.healthy`, reported by the Claude Admin API for a customer-owned storage bucket, remains informative in two cases where organization webhooks (beta) might deliver nothing. When buckets at several organizations, yours included, start failing on the same day, both storage events (`external_storage.failed`, `external_storage.recovered`) and the emails might be missed, and the field is usually `false`. When the default workspace's encryption key fails and it encrypts the endpoint's name, description, or signing secret, every event might be missed until the key works again, and the field stays up to date.